A picture of a chart plus a typed question can be sent to Claude from an OpenAI SDK; a recording or an attached file cannot. Anthropic's OpenAI SDK compatibility layer reads the image from the `url` of an `image_url` part and the question from a `text` part or a plain string, and it disregards both the image's `detail` and the message's `name`. The part types that end in a 400 error on a `user` message are `file` and `input_audio`.